The Whimsical plugin for Claude saves everything that a user creates in that user's Whimsical workspace. Its Claude marketplace listing states that the workspace is where "you and your team can continue editing and collaborating." A flowchart, mind map, wireframe or doc made from Claude is therefore kept in Whimsical, and work on it can carry on there.